**Five wrong assumptions about EFS with a customer-held bucket**

Each claim below misstates how Enterprise Frontier Safeguards (EFS) works on Claude Platform when a platform's customer holds the bucket and key. A linked workspace is one tied to a single customer's user profile.

**"Any linked workspace can be switched to EFS."** A workspace on Legacy zero data retention (Legacy ZDR) can't. That customer needs a new linked workspace, and the platform moves their traffic into it.

**"Attaching the bucket is the first thing to do."** For an eligible workspace, the platform begins by checking what turning on EFS changes, plus when and where Access Transparency turns on if traffic is flowing. Attaching the bucket comes second, followed by any customer key. The work goes through the Admin API with a credential able to attach storage.

**"The key always needs a separate request."** It may travel in the bucket request or in a later one. Either way, a customer who uses a key must have it attached before any request passes through the workspace.

**"The Amazon S3 files in Anthropic's documentation are there to be deployed."** The seven-role CloudFormation template and the Terraform file shown there are review copies that display each role's full policy. Their headers give deployment instructions, but deploying these copies is not allowed.

**"Borrowing only the trust policy is harmless."** No trust policy should be copied from them. The copies substitute `o-xxxxxxxxxx` for Anthropic's AWS organization ID, and a setup made from them fails **Test setup**.